`/compact` with a focus and a "Compact Instructions" section in CLAUDE.md are the two ways to control what Claude Code preserves during compaction, the step that condenses a conversation into a summary. The CLAUDE.md section lives in the project's instruction file, while the command takes its focus as text typed after it:

```
/compact focus on the API changes
```